An `mcp-name: <server-name>` line in the package README is the ownership-verification marker that the MCP Registry requires for PyPI and NuGet packages. It can be written as a line or as an HTML comment. For a Model Context Protocol (MCP) server named `io.github.my-username/weather`, the line reads:

```text
mcp-name: io.github.my-username/weather
```

Check that the README includes it when publishing fails with "Registry validation failed for package". npm packages use `mcpName` in `package.json` instead. The Registry is currently in preview.